Observation-driven iteration means revising an Agent Skill on Claude Platform according to how Claude actually uses it, with assumptions set aside. Two observations point to specific changes. If Claude reads files in an order the author did not anticipate, the structure might be less intuitive than the author thought. If Claude reads the same file repeatedly, the author should consider whether that content belongs in `SKILL.md`, the Skill's main instruction file.